A Compose file that works for her colleague gives Bea trouble on her Linux laptop, where her account has uid 1001. The MCP testing container can't read its encryption key, and she is tempted to make the file readable by everyone.

Loosening the mode is not the fix; changing the owner is. The MCP Inspector image runs as the `node` user with uid `1000`. Without Swarm, Compose secrets are bind mounts that keep the host file's owner and mode, so a key file with mode `0600` has to be owned by uid `1000` for the Inspector to read it. On a Linux host where the user's uid differs, Bea runs:

```bash
sudo chown 1000 ~/.config/mcp-inspector/secret-key
```

The file stays at `0600`, and the path set in `MCP_INSPECTOR_SECRET_KEY_FILE` becomes readable inside the container.